Audio, video, transcript, chat and screen share content from a Zoom session reach a developer's server over a connection separate from the one used for authentication and control. On that connection the client sets audio/video parameters (codec, resolution, fps), receives binary media data and answers heartbeats. The partner-built Zoom plugin for Claude, in the anthropics/knowledge-work-plugins repository, calls it the Phase 2 media WebSocket, or data plane, of Zoom RTMS.